Organization-scoped API keys appear in a Claude Admin API listing only when no workspace filter is applied. Passing the default workspace's ID does not surface them, since that returns keys scoped to the default workspace and nothing else, and no other workspace ID surfaces them either. To get every Developer API key that the calling credential can list, call the Python SDK's `client.organization.api_keys.list` without `workspace_id`.

```python
client = anthropic.Anthropic()

for api_key in client.organization.api_keys.list(limit=10):
    print(f"{api_key.id}: {api_key.name} ({api_key.status})")
```